For a freight-tracking tool, a developer lists every place the agent may look things up: `10.0.0.5`, `intranet`, `wiki.internal`, all of `co.uk`, and a German carrier whose site name contains an umlaut. Creating the agent returns a 400 `invalid_request_error`, with a message such as `allowed_domains.0: IP addresses are not supported...`.

Every one of those entries breaks a rule. The `allowed_domains` and `blocked_domains` lists for `web_search` and `web_fetch` in Claude Managed Agents reject:

- IP addresses in any form
- bare TLDs and registry suffixes, such as `com` and `co.uk`
- single-label names, such as `intranet`
- `localhost`, and hosts ending in `.localhost`, `.local`, `.internal`, `.localdomain` or `.invalid`
- non-ASCII names

The carrier's name is accepted once it is written in ASCII as `xn--` Punycode. For the UK sites, the developer lists each full domain. The IP address and the internal names have to leave the list.